**Q: I assumed hooking Claude Tag up to our OAuth server meant saving a permanent secret for our systems inside Claude. Is that how it works?**

A: No. With a Claude Tag authorization server connection, no long-lived credential for your systems is stored in Claude. Instead of relying on a saved secret, Claude presents a short-lived identity token to the OAuth 2.0 authorization server you run, and your server answers with one of your access tokens if it chooses to issue one. Agent Proxy is the component that holds that access token, and it holds each one only until the token expires. Claude uses the access token to call your APIs while it is valid.